**Briefing: the Code with Claude session on AI-native stacks at Cognition, Gamma and Harvey**

Code with Claude in San Francisco included a session titled "Building AI-native: Inside the stacks powering Cognition, Gamma, and Harvey." It brought together three teams that build AI-native products, Cognition, Gamma and Harvey, to talk about the architectural decisions behind their stacks. A stack here means the set of technologies and components that a product is built from.

The conversation covered four subjects:

1. **Multi-agent orchestration**, meaning the coordination of several AI agents that work together.
2. **MCP in production**, meaning the use of the Model Context Protocol in live products.
3. **Autonomous agent design**, meaning how to build agents that act on their own.
4. **Tradeoffs**, specifically the ones that each of the three teams had worked through along the way.

The first three subjects are technical areas. The fourth concerns the experience of the individual teams, since the tradeoffs discussed were the ones that Cognition, Gamma and Harvey had each dealt with while building.

A recording of the session is available on claude.com, through the session's page at https://claude.com/code-with-claude/session/sf-building-ai-native-inside-the-stacks-powering-cognition-gamma-and-harvey.